**Readiness probe on my self-hosted Claude Managed Agents server returns 503, though the process is running. Could a bad model provider credential cause that?**

It could. The server periodically checks its inference credential, the one it uses with the provider that receives its model calls, and feeds the result to the readiness probe. While the provider rejects that credential, the probe answers `503`, because `health.upstream_affects_readiness` defaults to `true`. Setting it to `false` stops a rejected credential from producing that `503`.

The check runs every `health.check_interval`, which is `60s` by default and can't go below `5s`. To check more often, put this in the YAML settings file:

```yaml
health:
  check_interval: 15s
```

The variables are `CMA_HEALTH__CHECK_INTERVAL` and `CMA_HEALTH__UPSTREAM_AFFECTS_READINESS`.